An architecture studio runs a blueprint-checking agent and has decided that its scripts should execute on the studio's render servers. One engineer wonders who will patch, restart and lock down the container afterwards.

The answer in Claude Managed Agents (beta) depends on the environment's `config.type`. Under `cloud`, Anthropic takes care of the container's lifecycle, its hardening and its networking. Under `self_hosted`, the agent loop still runs on Anthropic's orchestration layer, but tool execution happens on the studio's machines, and those three jobs pass to the studio.

Three hardening steps apply to the studio's container. Its processes should run as a non-root user, its root filesystem should be mounted read-only, and its capabilities should be dropped. Networking is also the studio's job: apart from `web_search` and `web_fetch`, which run on Anthropic's servers, outbound traffic goes wherever the studio's VPC or firewall permits.